`defaultEnabled: false`, which tells Claude Code that a plugin should start disabled when the user hasn't set it, doesn't hold for a marketplace plugin that another one depends on. When a user installs a marketplace plugin and that plugin starts enabled, the marketplace plugins it depends on start enabled along with it. If `deploy-tools` below starts enabled on install, so does `secrets-vault`, even when `secrets-vault` sets the field to `false`.

```json
{
  "name": "deploy-tools",
  "dependencies": ["secrets-vault"]
}
```